A recycling helper tells residents whether an item goes in bin A, B or C. Its Python code reads the second entry of `message.content`, which works for tricky items and crashes on easy ones like a newspaper.

With `claude-opus-5-6` on the Claude Messages API, thinking is on by default, and a response can hold a `thinking` block followed by a `text` block. On a simple question, however, the model might skip thinking and return the `text` block alone, which shifts its position. Looking the block up by `type` works in both cases:

```python
bin_letter = next(
    (block.text.strip() for block in message.content if block.type == "text"), None
)
if bin_letter not in ("A", "B", "C"):
    raise ValueError(f"Unexpected answer: {bin_letter}")
```

Here `strip()` trims whitespace before the comparison. The membership test then confirms that the reply is one of the three expected letters, and it also catches `None` when no `text` block exists.